Whatever a Claude Code channel emits ends up in Claude's session. If the channel server is connected to a chat platform or exposed on a public endpoint and forwards every message it receives, any person who can reach it decides what Claude reads. That exposure is prompt injection, and the fix is gating inbound messages: verifying the sender for real before a single event is emitted. Channels, which are MCP servers bridging outside systems to Claude Code, are a research-preview feature that Team and Enterprise organizations must switch on explicitly.